**How to write Recent Earnings Highlights for the S&P Global equity research tear sheet**

The tear-sheet skill in S&P Global's plugin (partner-built, in the anthropics/financial-services repository) includes an equity research template with a short recap of the latest earnings call. These steps follow the skill's instructions.

1. Label the period. Give the quarter and the date, as in "Q3 FY2025 — October 2025".

2. Plan for three or four bullets written with an investment lens. Equity analysts want segment-level specifics, so strategic themes are not the focus.

3. Open with guidance if management issued any. The first bullet carries a bold prefix, as in the skill's own example: "**Guidance:** FY2026 EPS of $19.40–$19.65, implying 9–10% growth; organic revenue growth of 6–8%." The skill regards guidance as the single most actionable forward-looking data point an analyst gets and says not to bury it among operating highlights.

4. Frame the headline result against consensus, meaning the Street's expectations, when the tools supply consensus estimates for the reported period. The pattern is "Revenue of $X beat/missed consensus of $Y by Z%." Without that data, describe results in absolute terms and growth rates only. Fabricating consensus figures is prohibited.

5. Cover segment performance and margins: which business lines accelerated or decelerated, and any commentary on cost structure or profitability trends.

6. Attribute commentary to the people who gave it. Phrases such as "Management highlighted…" or "CFO noted…" replace flat declarative claims. The intended effect is an earnings recap, not a summary of a press release.

The plugin's README warns that generated outputs and data are not guaranteed to be correct and should always be verified.